**AI Fluency for Scientists (beta): audience, size and outcomes**

AI Fluency for Scientists (beta) is a Claude Academy course. It is a structured program that teaches scientists how to approach their work in an AI-fluent way. The intended audience is working scientists in the life sciences, and that includes bench, computational and clinical researchers alike. No prior experience with AI is needed.

The program consists of 40 lessons and takes about 3 hours in total. Individual lessons run from 2 to 7 minutes, and most of them are hands-on exercises carried out in Claude. The course does not award a completion badge.

Three abilities are the stated learning outcomes. A scientist who finishes the course should be able to:

1. Get help analyzing sensitive data without sharing that data.
2. Ask for answers that can be checked, with the code, assumptions and sources shown.
3. Hand off a whole workflow and test whether the result can be trusted.

Alongside those abilities, the learner builds three things. The first is a workspace where Claude already knows the learner's research, so the learner can stop explaining it. The second is an agent that finds new papers in the learner's field and reports on them every week. The third is a five-task benchmark, meaning a standard test for AI models, that shows whether a new model is better at the learner's own work.